If your application isn't permitted to create, read or change a file that Claude has asked for, tell Claude through the tool result. Send a `user` message with a `tool_result` block, give it the call's `tool_use_id`, add `"is_error": true`, and put an explanation such as "Error: Permission denied. Cannot write to file." in `content`. This is the way to handle permission errors when implementing `str_replace_based_edit_tool`, the client-side text editor tool of the Claude API.